The next operation is the point at which a running Claude Managed Agents session starts following a changed rule about where its vaulted secret is placed. If a session is failing because a service reads the key from the request body and the credential covers headers only, enabling the body on the credential reaches that same session when it next operates. The change is an update to `injection_location`, the `{header: bool, body: bool}` object on an `environment_variable` vault credential.